**Q: Does listing Code Artifacts in Anthropic's Compliance API cover the organizations under our parent organization? That's what I've been assuming.**

A: Your assumption holds. The List Code Artifacts endpoint lists Artifacts owned by organizations under the parent organization:

```
GET /v1/compliance/apps/code/artifacts
```

Note the `code` segment in the path, which sets these endpoints apart from the ones at `/v1/compliance/apps/artifacts/{artifact_version_id}`. To download the content of one version of a Code Artifact, the Compliance API provides `GET /v1/compliance/apps/code/artifacts/{artifact_id}/versions/{version_id}`, which streams that version's content as the response body.